**I've created the Claude app in OneLogin and I'm looking at the Configuration tab. Which values do I paste in, and what goes in the validator field?**

Three fields in the Configuration tab take values from the WorkOS setup flow, the single sign-on setup found in your Claude organization's settings:

- Audience (EntityID)
- ACS (Consumer) URL
- ACS URL Validator

For the ACS URL Validator you have two options: a regex (regular expression) that matches the ACS URL, or an exact match of that URL. Keep the WorkOS flow open beside the OneLogin Admin portal so you can copy from it. These fields apply to Claude Team plans, Enterprise plans, and Console organizations with a parent organization.